**Rubric wording for a Claude judge**

A rubric tells a Claude judge what to look for in an app's output, and it should consist of concrete, checkable claims. Two examples are "the response cites at least one source from the context" and "the response does not fabricate API parameters". A vague scale such as "rate helpfulness 1-5" is the form to avoid. This guidance holds whether the rubric is used pointwise, to score a single output, or handed to a pairwise judge choosing between two.